The `output_format` argument behaves identically in 0.x and 1.x of the `anthropic` Python SDK when a model class is passed to the SDK's helpers. An upgrade search for `output_format` returns those lines along with a second form, and only the second is what the upgrade concerns:

```
output_format=Model     helper argument, unchanged in 1.x
output_format={...}     raw dict, concerned by the upgrade
```